**How do I keep a Claude SDK tool runner from looping forever once I start editing its state?**

Use two safeguards. First, change the state only under a condition, for example when the stop reason is `tool_use`. The beta tool runner exits when Claude's message has no tool calls and the history is unmodified, so leave those turns untouched to preserve that exit.

Second, cap the loop with an iteration limit. Python and TypeScript call it `max_iterations`, C# and PHP use `maxIterations`, Java has `.maxIterations()`, and Go uses `MaxIterations`. In Python, passing `max_iterations=10` to `client.beta.messages.tool_runner(...)` stops the runner at that limit if Claude hasn't already replied without a tool use.